**Q: When I drop a file into the assistant-ui Managed Agents quickstart, where does it end up inside the sandbox?**

It lands at `/mnt/session/uploads/<file_id>/<name>`. The assistant-ui × Claude Managed Agents quickstart (`managed-agents/assistant-ui` in anthropics/claude-quickstarts) attaches files to a session with `sessions.resources.add`, and that call's `mount_path` parameter is the absolute path inside the container. Its default is `/mnt/session/uploads/<file_id>`.

The quickstart's composer, the box where you type and attach files, adds the basename after the file id. Each part has a job. The file id keeps two uploads with the same filename from colliding, so a second `sales.csv` gets its own directory. The basename keeps the path readable.